**Adding an explanation beside tool_reference blocks broke my request**

*My custom tool hands back `tool_reference` blocks, and I figured a PDF summary in the same `tool_result` would help Claude. The Messages API now says `cannot be mixed with other content`. Surely a document is allowed even if plain text isn't?*

No, documents are excluded too. In the Claude Messages API, once a `tool_result` carries `tool_reference` blocks, its `content` can't also hold text, an image or a document. The request fails with a 400 `invalid_request_error` before Claude is called.

Strip out everything else so that only the `tool_reference` blocks remain in `content`. Claude doesn't receive the part you remove. If it needs that summary, return it from a later tool call.